`subbly-catalog`, one of the components of the Subbly Ecommerce Toolkit plugin in the Claude marketplace, creates and changes what a store on the Subbly ecommerce platform sells. Its scope takes in one-time products, gift cards, subscription products, variants, plans and prices. It also handles bundles of two kinds, fixed and build-your-own, with subscription boxes and kits among the examples that its description gives.